**Recognizing `ekey_` and `uprof_` values**

A string such as `ekey_01SDCCSbTxrXDpWc1phhtcfK` matches how the Claude API's sample external key config is identified, and it sits in the `id` field. A value like `uprof_01SDCCSbTxrXDpWc1phhtcfK` in the same object is the `user_profile_id`. The marker `"external_key"` is found under `type`. All three values come from the sample 200 response of Get External Key, the beta endpoint `GET /v1/organizations/external_keys/{external_key_id}` that returns a CMEK config.